**Projects in Claude**

Projects in Claude work like persistent workspaces instead of isolated chats. A Project maintains context across all of the conversations held within it, and that context includes uploaded files, previous work and ongoing decisions. Two mechanisms carry it from one conversation to the next: Project Knowledge and Memory. The continuity applies to conversations inside that Project.